A more complex task or a longer conversation uses more tokens, and sending work to a different model changes what each token costs. Those two variables, tokens consumed and model chosen, together determine an organization's Claude Code bill. Picking a model that fits the job is therefore one of the main ways to manage the total, since per-token prices differ between models. Both variables matter because of the consumption-based pricing that applies to Claude on Google Cloud.